A research assistant product runs sessions that last a long time. Whenever a customer replaces or disconnects a data-source login, the developer's backend tears down that customer's session and starts a new one so that the change is noticed.

The teardown is unnecessary in Claude Managed Agents (beta). Logins for third-party services are stored as credentials in a vault, the collection tied to one end user and passed to the session in `vault_ids`. The platform re-resolves those credentials periodically, both during a session and during the vault lifecycle. As a result, rotating, archiving or deleting a credential takes effect in running sessions without a restart.

The backend only has to change the credential itself. For a replaced login it updates the secret value, in Python with `client.beta.vaults.credentials.update`. For a disconnected login it archives or deletes the credential.